# Worked example: three fixes in a repository you never cloned

Priya contributes to a command-line tool on GitHub a few times a year. She has access to the repository but no copy of it on her laptop, and three open issues are assigned to her. She decides to use Claude Code cloud sessions, which run on cloud infrastructure rather than on her machine.

**No local setup.** A cloud session can work on any GitHub repository she has access to, so she skips cloning and skips building a development environment. This is why cloud sessions suit occasional contributions like hers, as well as exploring a codebase one is still learning.

**Three tasks at once.** She starts one task per issue. All three point at the same repository, which is allowed: multiple tasks can work on one repository simultaneously. Each has its own isolated environment, moves ahead independently and leads to its own pull request.

**Credentials.** The tasks need her GitHub access, but her credentials never sit directly in the environments where Claude is working. A secure proxy handles the authentication.

**Time away.** Priya turns to other work. This is the asynchronous pattern: assign a larger task, let Claude proceed by itself, and review the completed work later.

**Review.** As each task finishes, Claude pushes the changes to a new branch in the repository and Priya gets a notification. She reviews each set of changes and creates the pull request straight from the interface. Every pull request contains all of Claude's work on that issue, and she can add changes of her own.